**Q: Our senior inspector says the colour is off on a batch but has no measurement. I'd guess an AI tool throws that out as opinion. Does Claude for Manufacturing discard it?**

It keeps it. The plugin's ncr-writeup skill treats remarks such as "The surface looks wrong," "It sounded rough" and "The colour is off" as real observations that are often correct, since an experienced inspector's eye is genuine evidence. The skill calls these subjective findings and gives Claude three instructions for them: capture the finding as observed, state explicitly that no measurable requirement was cited, and set this flag:

```
is_subjective: true
```

Your inspector's remark would be recorded as observed and marked as unmeasured.